Before writing any scheduling logic for a farm cooperative's shared-tractor calendar, a developer drafts a helper that opens a text file, strips the newline from an API key and hands the key around as a function argument.

A Python program for Claude tool use, in which Claude asks the program to run functions it has described, needs none of that. The Anthropic Python SDK client reads the key from the `ANTHROPIC_API_KEY` environment variable. With that variable set where the program runs, setup takes two lines and no key appears in code:

```python
import anthropic

client = anthropic.Anthropic()
```

The same `client` then sends each request through `client.messages.create`, with a model such as `claude-opus-5-6`, a `tools` array defining the calendar function and the member's message in `messages`.